**Planning an admin screen for uploads. Which file operations can it offer?** *Backend is self-hosted Claude Managed Agents with the Files API. I've sketched list, details, delete and download buttons.*

Three of your four buttons will work. Through the Files API, which is in preview on self-hosted servers, a client can upload files, list them, read a file's metadata, and delete it. Downloading an upload isn't possible, so remove that button or serve the original from a copy that your own application keeps. The restriction covers uploaded files. Files that an agent writes under `/mnt/session/outputs` in its sandbox are a separate case, and clients can download those when the server copies files out of sandboxes.